**Q: I'm fairly new to P&Ls. Could you walk me from the top line to the bottom line of the layout that the financial-statements skill in Anthropic's finance plugin uses?**

The income statement template in that skill, found in Anthropic's knowledge-work-plugins repository, runs top to bottom like this:

1. Revenue, listed as product, service and other revenue, leading to total revenue
2. Cost of revenue
3. Gross profit
4. Operating expenses, leading to total operating expenses
5. Operating income (loss)
6. Other income (expense)
7. Income before taxes
8. Income tax expense
9. Net income (loss)

Under cost of revenue the template has only a placeholder row, `[Cost items]`, instead of fixed line names. A statement built on this layout should be reviewed by qualified financial professionals before use in reporting or filings.